**`GET /v1/models` on a Claude Desktop on 3P gateway**

`GET /v1/models` is an optional endpoint for a self-hosted LLM gateway used as the inference provider of Claude Desktop on third-party (3P). When the gateway implements it, Claude Desktop discovers the available models from the gateway's response. A gateway without this endpoint can still be used, but the administrator then has to list the models, which is done in the `inferenceModels` setting.